`ca.crt`, the certificate of your certificate authority (CA), can be reused under the "Your own server certificate" option for a Claude Enterprise MCP tunnel. If you already created a CA for this option and it's active on the tunnel, use that file and skip creating and adding a CA. The tunnel has two places for CAs, and a new CA takes one of them.